Agents sometimes need credentials while a session is running, and Claude Managed Agents (beta) provides a place to store them for that use. This store is called a vault. A developer who wants to keep credentials available to agents during sessions works with vaults through the Claude API, where each vault is represented by an object of the type `BetaManagedAgentsVault`.